**Where Zoom Phone metrics are read**

Eleven GET operations in the Zoom Phone API sit under the path prefix `/phone/metrics/`, with no POST, PATCH or DELETE among them. A developer uses them to retrieve call logs, a call's QoS (quality of service), metrics for past calls, tracked locations and emergency services information, for example:

```
GET /phone/metrics/call_logs/{callId}/qos
```

Although the URLs say "metrics", the tag that groups these endpoints is named Dashboard.